**Insert @-Mention Reference (Claude Code VS Code extension)**

Insert @-Mention Reference is a command in the Claude Code extension for VS Code. It adds a reference to the current file and selection to your prompt. The keyboard shortcut is `Option+K` on Mac and `Alt+K` on Windows and Linux. The editor must be focused when you use it, so keep focus in the file you want to reference. No minimum extension version is listed for this command.